**Fireworks when Claude says "merged"**

When Claude says the word "merged", fireworks go off over the theme, the animated backdrop behind the chat in the Claude desktop app. This effect comes from Theme Examples, a plugin in the Claude marketplace. A user who wants the fireworks without waiting for Claude to say that word can launch them manually with the plugin's command:

```
/fireworks
```